Async tools, launched by Anthropic on December 9, 2026, let an application tell Claude that a tool's result will come later. Adopting them does not mean rewriting tools: developers can keep their existing tool definitions. The choice of which results to send later is made call by call.